The `between_tools` thinking type works on Claude Sonnet 5.5, where it switches thinking off, but Claude Sonnet 5.6 does not support it. A Claude API request to Claude Sonnet 5.6 that contains

```text
thinking: {"type": "between_tools"}
```

is rejected with a 400 error, and the error message opens with:

```text
"thinking.type.between_tools" is not supported for this model.
```

The rejection follows from how Claude Sonnet 5.6 operates: adaptive thinking runs on each request it handles, and thinking can't be disabled.